Grace is writing the policy for an encryption key in AWS KMS at a weather-data company. She wants the key scoped to one Anthropic Workspace's encrypted data and needs the right value for the condition.

The Anthropic Terraform provider exposes it as `compartment_id`, a read-only String on the `anthropic_workspace` resource. It identifies the Workspace's encryption compartment. When configuring an AWS KMS customer-managed encryption key (CMEK) that isn't bound to a user profile, Grace references this value in her KMS key-policy condition, which scopes the key to that compartment. Anthropic's CMEK integration guide describes the required key configuration.

Her colleagues on other clouds can skip this step. On GCP and Azure, Anthropic enforces the compartment binding automatically, so the value does not need to be referenced in the key configuration.